**The 70pt floor for prose rows**

About 70pt is the lowest height to specify for a blank table row in which students write prose. Blank cells are treated as room for answers, and the Word renderer already gives them a minimum height banded by grade without any setting. The floor matters when a height is set by hand in `differentiation.json`, which on the Word path of the `k12-lesson-differentiation` skill (anthropics/k12-teacher-skills) is done with the table block's `empty_row_height_pt` field.